Three severity levels, `info`, `warning` and `critical`, are available for alerts in the freeform breakout of Anthropic's Agent SDK workshop, and each alert takes one of them in its `severity` field. An alert object additionally holds `fired_at`, `service` and `message`:

```json
[{"fired_at": "...", "service": "...", "severity": "info|warning|critical", "message": "..."}]
```

A participant saves this array in `02-breakouts/freeform/data` under the name `alerts.json`, where it feeds the `ops` tool category.